**I don't care about the status code. I just need one branch for "the Claude API answered with an error." What is it per language, and does it cover streaming?**

The catch-all for error responses is `AnthropicServiceException` in Java, `APIStatusException` in PHP, `APIStatusError` in Ruby, `errors.As(err, &apierr)` in Go, and `CallError::Api(error)` in Rust.

Streaming splits the languages into two groups. The Java, PHP and Ruby classes also catch an error event, which is an error that the API sends inside a stream. Go and Rust need a separate check. Rust matches `StreamError::Event(error)`, and Go inspects the stream's own error:

```go
var apierr *anthropic.Error
if errors.As(stream.Err(), &apierr) {
    // error event in the stream
}
```

None of these branches covers connection failures or client timeouts, which have other handlers.